String concatenation is how a sailing-school scheduler currently builds its Claude login link. Now that the server submits the login values in advance, the developer wants a tidy Python function that produces the link to send students to.

With a pushed authorization request in Sign in with Claude (beta), the back end has already posted the values and received a `request_uri`, a reference valid for 600 seconds. The link needs only that reference and the client ID:

```python
from urllib.parse import urlencode

AUTH = "https://auth.claude.com"

def authorize_url(par: dict) -> str:
    query = urlencode({"client_id": CLIENT_ID, "request_uri": par["request_uri"]})
    return f"{AUTH}/oauth/authorize?{query}"

redirect_to = authorize_url(par)
```

Here `par` is the dictionary of values saved from the push, and `CLIENT_ID` is the app's client ID. The back end replies to the student's click with a 302 redirect to `redirect_to`.